A lab technician on a Windows workstation writes a Claude Code policy into her own registry hive, setting the option that lets her plugins override deny rules. It is the only policy on the machine, and her plugins are still overruled.

The built-in `sec-default` mod, which holds deny rules over the plugins a person installs, does not take `allowModsToOverrideDenyRules` from a policy that no administrator composed. Two cases are treated this way:

- The only policy is a document the person can write themselves, namely the Windows `HKCU` hive.
- The only policy is a remote one that the server has not yet confirmed this session.

Her situation is the first. The policy she wrote is not ignored: it still holds what it holds. It simply grants nothing, so the option has to come from a policy that an administrator composed.